`404` is an expected response while zero data retention (ZDR) access is still off. A request through the workspace for your ZDR-eligible customers to a Claude model that your terms cover returns either that status or the `400` error for model-specific data retention requirements until access is on. Leave 30-day retention off in that workspace; enabling it to clear the error is a mistake. If the error continues, contact your Anthropic account team.